The robotics-kit division of a toy company wants a running record of its own Claude activity. Its developer assumes that this means persuading head office to switch something on for every division.

The division's Claude Console organization is a linked organization, one of the workload organizations under a Claude Enterprise parent. When it accepts the Enterprise Frontier Safeguards (EFS) and Enterprise Data Controls terms, the Compliance API turns on and starts recording its activity. The change doesn't spread to the parent or to the other organizations under it.

Two consequences matter before accepting. The division can't turn off the Compliance API itself. And if the parent organization turns on the Compliance API later, a key for the parent can read the division's activities, including the earlier ones.